A technical writer, Kenji, updated the name and website in his company's published MCP server description and wants to know whether the running server says the same things.

That description is a Server Card, a static JSON document for a remote MCP server, and the MCP Inspector web client (since 2.21.0) compares it for him. On a Streamable HTTP or SSE connection, the **Server Card** section of **Connection Info** checks six card fields against the server's `serverInfo`: `name`, `version`, `title`, `websiteUrl`, `description` and `icons`. A mismatch appears in the differences table, where the live value is authoritative.

One result can surprise him. A modern-era server is allowed to omit `serverInfo`. The Inspector then does not grade those six fields and lists them as "Not compared, not reported by the server".